**Avoiding a rewrite of every `httpx` import in a Claude API application**

Version 1.x of the `anthropic` Python SDK runs on `httpx2`, a fork of `httpx`, which leaves an application with many `httpx` imports facing many edits. It also raises a question about tools that patch `httpx`, such as Sentry or OpenTelemetry in production and `vcrpy`, `respx` or `pytest-httpx` in tests. A single call handles both concerns, provided it is placed first in the entry point. That call is `httpx2.alias_httpx()`.

```python
# top of the application's entry point
import httpx2
httpx2.alias_httpx()

import anthropic
```